In a hurry before a demo, a contractor building a car-wash loyalty app reaches for the GitHub token already saved on his laptop. It can touch every project he has for every client, while the agent needs only one.

Claude Managed Agents (beta, header `managed-agents-2026-04-01`) uses the `authorization_token` on a session's `github_repository` resource to clone the repository and to push to it. The warning for that field is direct: use fine-grained personal access tokens with the minimum required permissions, and avoid tokens with broad access to your GitHub account.

He creates a fine-grained personal access token limited to what this job requires and passes it in the Python `resources` entry:

```python
{
    "type": "github_repository",
    "url": "https://github.com/org/repo",
    "authorization_token": "ghp_your_github_token",
}
```

The account-wide token stays out of the session.